Requesting a copy of personal data, objecting to its processing, or asking for deletion are options for a user of consumer Claude products such as Free, Pro and Max, and they extend to Anthropic's training activities. Two cautions apply: the rights have limits, and the process for handling requests that concern the training dataset is complex. The rights are explained in Anthropic's Privacy Policy, which, along with the Trust Center, also tells people how to contact Anthropic on a privacy topic.